"A brand-new workspace under our old no-retention deal can't store anything with Anthropic, right?" asks a developer migrating a mining company's internal drill-log summarizer. That assumption is unsafe at first.

An organization with a Legacy Zero Data Retention (ZDR) arrangement gets Enterprise Frontier Safeguards (EFS, in beta) on Claude Platform on AWS only by creating a new workspace and selecting the **Enterprise Frontier Safeguards** card during creation. An existing workspace on **Legacy ZDR** shows the card as **Ineligible**.

Until the bucket selection takes effect, Sealed Safety Data (prompts, responses and model reasoning, encrypted in Anthropic's format) might go to Anthropic-managed storage, new workspace and Legacy ZDR notwithstanding. The developer keeps real traffic on the existing workspaces and sends the new one only test requests with no sensitive data until the setup check is finished.